Apple's OS 27 betas introduced a server-side language model API in the Foundation Models framework. A Swift app that reaches Claude through that API should allow for changes, since APIs might change during the beta period. The package built against it is Claude for Foundation Models, whose status on the Claude API is beta.